`CLAUDE_TAG_ISSUER` and `CLAUDE_TAG_ISSUERS` are the environment variables that control which token issuers the Claude Tag custom gateway sample (GitHub repository anthropics/claude-tag-wif-gateway-sample) accepts. With neither variable set, the gateway accepts tokens only from `https://identity.anthropic.com/agents`. The singular `CLAUDE_TAG_ISSUER` switches it to a different issuer. The plural `CLAUDE_TAG_ISSUERS` holds a comma-separated list of every issuer to accept, and it takes precedence over the singular variable. When the gateway runs in Docker, the list goes on the `docker run` line as `-e CLAUDE_TAG_ISSUERS=...`.